**Q: I heard Zoom has a Postman collection for trying out requests interactively. True?**

True. The partner-built Zoom plugin's OpenAPI reference, in the anthropics/knowledge-work-plugins repository, notes that Zoom provides a Postman collection for interactive API exploration. To load it, open Postman, click Import, and enter this URL: https://www.postman.com/zoom-developer/zoom-developer-api. The reference also links a page for the collection at https://marketplace.zoom.us/docs/api-reference/postman. Keep the two addresses straight: the postman.com address is the one you paste into Postman's Import step, and the marketplace.zoom.us address is the link given for the Postman Collection itself.